**A gateway switch that may be missing from the console**

Admins preparing Claude Code in the terminal may look for a gateway-related switch in the Enterprise Admin Console and not find it. Its absence means that it's turned off. Organizations that use an identity provider see no difference in terminal sessions from this switch at all. The switch in question is called **Gateway-managed Claude Code**.